# Code review: a weekly digest query against the Claude Compliance API

The digest should report data exports, organization deletions and changes to Claude Code retention. The proposed request to the endpoint that lists activities for the authenticated tenant was:

```http
GET /v1/compliance/activities?activity_types[]=org_data_export_completed&activity_types[]=org_deletion_requested&exclude_activity_types[]=org_creation_blocked
```

**Comment 1: the two filters conflict.** `activity_types[]` cannot be combined with `exclude_activity_types[]`. The exclusion is also unnecessary, since `activity_types[]` already limits results to the named types. `org_creation_blocked`, which records that organization creation was blocked, stays out if it is not named.

**Comment 2: exports have three stages.** `org_data_export_started` and `org_data_export_completed` describe the export job. Retrieval of the file is a different activity, `org_data_export_accessed`, recorded when the export file is accessed or downloaded via a signed URL. Do not confuse these with `org_data_residency_updated`, which is about inference data residency settings.

**Comment 3: a request is not a deletion.** `org_deletion_requested` says that deletion was requested. An organization deleted through a bulk operation is recorded as `org_deleted_via_bulk`.

**Comment 4: the retention event is missing.** `org_claude_code_zero_data_retention_disabled` means that a primary owner disabled zero data retention for Claude Code. From then on, Claude Code content is retained according to the organization's data retention settings.

The revised request:

```http
GET /v1/compliance/activities?activity_types[]=org_data_export_started&activity_types[]=org_data_export_completed&activity_types[]=org_data_export_accessed&activity_types[]=org_deletion_requested&activity_types[]=org_deleted_via_bulk&activity_types[]=org_claude_code_zero_data_retention_disabled
```